**Q: Every PR Steward push seems to trigger another paid Code Review. Can I turn that off safely?**

You can turn it off, but prepare first. By default, each push from PR Steward can start a billed review from Code Review. The **Skip reviews of Steward's own pushes** switch has Code Review skip those pushes so that you pay for fewer reviews.

The risk is that PR Steward's commits can merge unreviewed, because a required **Claude Code Review** check still passes when the review is skipped. Before you enable the switch, use GitHub branch rules to require an approval after each push: dismiss stale approvals on new commits, or require approval of the most recent push. If you use Claude Approvals, also check whether your policy allows merges without human review.